System prompts for parallel tool use (several tool calls in one response) on Claude 4 and later models come in a basic and a stronger version. The basic version is a single sentence:

```text
For maximum efficiency, whenever you need to perform multiple independent operations, invoke all relevant tools simultaneously rather than sequentially.
```

The stronger version is a longer block wrapped in `<use_parallel_tool_calls>` tags, recommended if the default isn't sufficient.